**Finding data in an archived Managed Agents session response**

Someone reading the example JSON for an archive request in the Claude API's Managed Agents beta finds identifiers in `id` (`sesn_` prefix), `environment_id` (`env_`), `vault_ids` (`vlt_`) and `deployment_id`. Time fields are `created_at`, `updated_at` and `archived_at`. Descriptive values appear in `title`, `status`, `type` and `metadata`, and measurements in `stats` and `usage`. The remaining keys are `agent`, `async_tools`, `budget`, `outcome_evaluations` and `resources`. Together they form the top level of the session that Archive Session returns.